**Q: I filtered the Entra sign-in logs by the Claude app and found no failures, yet my user is blocked. Am I filtering wrong?**

Possibly. Claude's Microsoft 365 connector involves two applications in Microsoft Entra, and a request blocked by Conditional Access can be logged under either one: **M365 MCP Server for Claude** or **M365 MCP Client for Claude**. A filter on one application can miss failures recorded under the other, so filtering by the affected member is more reliable.

Don't filter by resource, because that hides some of the rows. Also make sure that you're on the User sign-ins (non-interactive) tab of Sign-in logs. The interactive tab shows the member's own sign-in, which usually appears as successful.